Monitoring, alerting and root cause analysis were the tasks Anthropic attributed to the infrastructure and operations teams at JPMorganChase when it wrote about the firm on November 9, 2026. For all three, the tool those teams relied on was Claude Code, the Anthropic product whose expansion across JPMorganChase was the subject of that article.